**Validating a stored MCP OAuth credential is basically a read, so why is my Viewer account refused? Claude Models on Google Cloud (Anthropic managed).**

The check has its own permission, `vaults.verify`, and it isn't among the read-only ones, which are the `get` and `list` permissions. The route is:

```
POST /v1/vaults/{vault_id}/credentials/{credential_id}/mcp_oauth_validate
```

Only `roles/claude.admin` and `roles/claude.user` include `vaults.verify`. Your `roles/claude.viewer` account has `vaults.get`, so it can read the credential, apart from secret fields that are never returned. That permission doesn't authorize validation, and Google Cloud responds with HTTP 403. To run the check, have one of the two higher roles granted on the Google Cloud project.